# Troubleshooting Claude Projects

**Claude doesn't know something I told it in another chat in the same project.**
Context is not shared across separate chats within a Claude project unless the information is added to the project knowledge base. Project knowledge is the collection of documents uploaded to the project, and Claude automatically takes it into account together with the prompt in each of the project's chats. Put the information there, and later chats can use it.

**A file I attached during a chat is missing from the project knowledge.**
This is intended. A file uploaded in the course of a conversation stays separate from project knowledge, which lets you give Claude context or examples without cluttering the knowledge base. If every chat needs the file, add it to the knowledge base.

**Answers don't reflect my team's terminology or background.**
Check whether the documents that contain this material have been uploaded to the project. Project knowledge is what lets Claude align its responses with a team's goals, vocabulary and background.

**The knowledge base is getting close to the context window limit.**
Claude handles this automatically by turning on RAG (retrieval-augmented generation) mode. In that mode it searches the project knowledge and brings in only the relevant parts. Capacity grows by up to 10x, and response quality is maintained.

**I can't find a project that a colleague shared with me.**
Open the "Shared with Me" tab, which lists projects that other people have shared with you. Claude also sends an email notification when someone shares a project with you. Project sharing within an organization is a feature of Claude for Work plans (Team and Enterprise).